**How many Claude Code instances can work at once?**

Picture four VS Code windows open together. One is updating document tests, another is adding logging, a third is building note-taking tools and the last is adding a subtract tool. Each runs its own Claude Code instance. Four is only an example, because the setup grows to however many instances you are able to manage. What makes this possible is the Git worktree approach, in which each instance has a separate directory with a full copy of the project and its own branch.